Seconds after an engineer at an e-bike rental company scales a Deployment to zero, its pods come back. She is trying to quiet the fleet-maintenance agents for an upgrade, and the cluster is kept in line with a Git repository by a deployment tool.

That tool is restoring what she stops. When Argo CD or a similar tool manages self-hosted Claude Managed Agents on Kubernetes, its automated sync must be turned off before work is stopped for an upgrade. Left on, it can undo changes and restart stopped components.

Sync stays off until two conditions are both met:

1. Everything runs again.
2. The tool's source matches what was deployed.

The second condition means that she updates the repository to reflect the new release's settings before she re-enables sync, so that the tool doesn't undo the upgrade's changes.